**Our environment updates in the Claude API suddenly return 403 `environment_update_disabled`. Are our environments broken?**

No, your existing environments still work as they are. The Claude API's beta Update Environment method (`POST /v1/environments/{environment_id}`) returns HTTP 403 with the error code `environment_update_disabled` when Anthropic has turned off updating environments for your organization. The restriction is on making changes, and it applies to the organization, so the contents of your request body aren't the cause. The code shows up in the response body under `error.details.error_code`. Among the method's specific error codes, it is the only one with status 403, and the others use status 400.